**Comparing two versions of the same request**

Lay the request your code produced next to the request that actually went out to Claude, and look for differences. This comparison is the recommended step whenever traffic to a model with preserved thinking, for instance Claude Mythos 5.1, goes through a library, proxy, or gateway. Sending history back unchanged, fixing `system` and `tools`, and appending updates protects thinking blocks only when no layer alters the request afterward. A rewrite of that earlier content can fail Claude Platform's prefix check even though the application itself edited nothing.